Having no repository for a marketplace is no obstacle to offering plugins in Claude Code, because the plugin list can be written directly in a settings file. The plugins themselves must still come from outside, from GitHub or npm for example, and each needs its own entry in `enabledPlugins` before it is on. To set this up, add an `extraKnownMarketplaces` entry whose `source` object repeats the marketplace key in `name` and has the type `settings`.